**Claude found my recent emails but nothing from a few years back, and I know those messages still exist. I assumed it searched everything, archives included?**

It depends on which archive holds them. With a work or school account, email search through the Microsoft 365 connector for Claude covers your primary mailbox, including the Archive folder inside it, plus any shared mailboxes you can access. The Online Archive, also called the In-Place Archive, is a separate mailbox, and the connector doesn't search it. If a retention policy moved your older messages there, they won't appear in Claude's results. Messages in the Archive folder of your primary mailbox remain searchable.